**Build failure: the Go compiler rejects `client.Files.New`**

*Symptom.* A Go program that is meant to send a text file to the Claude Files API does not compile. The offending line calls `client.Files.New`, and switching it to `client.Files.Create` does not help.

*Cause.* Both names are guesses. In the Claude API Go SDK, the upload method is `client.Files.Upload`, and its parameters go in `anthropic.FileUploadParams`.

*Fix.* Open the file, arrange for it to be closed, and call the correct method:

```go
f, _ := os.Open("./upload_me.txt")
defer f.Close()

meta, err := client.Files.Upload(ctx, anthropic.FileUploadParams{
    File: anthropic.File(f, "upload_me.txt", "text/plain"),
})
```

*If the `File` line is the next error.* That field expects an `io.Reader`, Go's interface for a stream of bytes, so a path string does not fit. The handle from `os.Open` is a reader. Wrapping it in `anthropic.File` adds the filename and the content type, here `"upload_me.txt"` and `"text/plain"`, which are attached for the multipart encoding of the upload.

*Check the SDK version too.* The Files API is out of beta, and the call above sends no beta header. Using `client.Files` this way requires Go SDK 1.65.0 or later. Examples that mention `files-api-2025-04-14` come from the beta period and should not be copied into new code.

*After it builds.* Handle `err`, then keep `meta.ID`. That value is the `file_id`, the identifier that later message requests use to reference the uploaded file.